# Troubleshooting: Claude Code workflow and skill settings that seem not to behave

**Symptom: the Dynamic workflow size row has vanished from `/config`.**
A settings file sets `workflowSizeGuideline`, the key that advises Claude on the number of agents for the dynamic workflows it writes. Claude Code hides the row while any settings file defines that key, and the file's value overrides the menu choice kept in `~/.claude.json`. Check `~/.claude/settings.json`, `.claude/settings.json`, `.claude/settings.local.json`, and your organization's managed settings.

**Symptom: mentioning `ultracode` in a prompt launches a dynamic workflow.**
This is the default, since `workflowKeywordTriggerEnabled` starts as `true`. Switch off **Ultracode keyword trigger** in `/config`, or add the key to any settings file:

```json
{
  "workflowKeywordTriggerEnabled": false
}
```

**Symptom: `"disableBundledSkills": false` is set, yet bundled skills are missing.**
Look for the environment variable `CLAUDE_CODE_DISABLE_BUNDLED_SKILLS`. A value of `1` turns bundled skills off for that one session. The variable and the setting cannot undo each other: once either one has switched bundled skills off, the other has no way to restore them.

**Symptom: a change made in the `/skills` menu does not show up in `.claude/settings.json`.**
The menu records its choices under `skillOverrides`, the key that hides or collapses individual skills, and it saves them to the local file `.claude/settings.local.json`. Open that file to see the values. Because `skillOverrides` is valid in any settings file, you can copy the entries into the project file if they belong there.